**Which address from the identity provider goes where**

Marguerite, IT lead at a publishing house, has registered the desktop app at her identity provider. She copied a long address ending in `/.well-known/openid-configuration` and doesn't know how much of it to paste.

In Claude Desktop on third-party (3P), the `inferenceGatewayOidc` object requires `clientId`, the OAuth client ID of the desktop app registration (a public client with PKCE). She then sets either the HTTPS `issuer` or, instead, the HTTPS `authorizationUrl` and `tokenUrl`. The `issuer` is the discovery URL without `/.well-known/openid-configuration`:

```
clientId: "<client ID of the registration>"
issuer: "https://idp.example.com"
```

If the `issuer` value in the discovery document ends with a slash, hers must end with one too. `inferenceGatewayOidc` is deprecated in favor of `inferenceIdpOidc` but keeps working, with no end date set.